The allowlist pattern for an `mcp_toolset` enables only specific tools from a remote Model Context Protocol server. In the Claude Messages API's MCP connector (beta), it sets `enabled: false` in `default_config`, which applies to the whole set, and then sets `enabled: true` for each chosen tool name in `configs`. This toolset turns on `search_events` and `create_event` and leaves the rest disabled:

```json
{
  "type": "mcp_toolset",
  "mcp_server_name": "google-calendar-mcp",
  "default_config": {"enabled": false},
  "configs": {
    "search_events": {"enabled": true},
    "create_event": {"enabled": true}
  }
}
```